The maker of a website-builder product runs a coding agent entirely on Claude Opus 5.5 and wonders whether a cheaper helper could take over some of the legwork.

Multiagent orchestration in Claude Managed Agents supports this: an orchestrator delegates work to subagents. Anthropic measured Claude Opus 5.5 at `medium` effort directing Claude Haiku 5.5 subagents at `medium` on its internal coding benchmark. The baseline was Claude Opus 5.5 alone at `medium`, which passed 72.1% at $4.78 USD per attempt.

With no added prompt, the pair passed 68.8% at $3.35 USD, 30% cheaper and 3.3 points lower. With a 113-word delegation prompt as the orchestrator's system prompt, it passed 67.9% at $3.27 USD, 32% cheaper and 4.2 points lower. The two results sit close together, so the developer can begin with one predefined subagent and no added prompt. Costs exclude session runtime.